A freelance developer named Ikenna is wiring up a shopping cart widget that renders inside Claude as an MCP App. His server returns a list of items along with a timestamp and a counter, but in the widget's TypeScript code those fields have no useful types, and he keeps sprinkling ad hoc workarounds around each access.

The cause is the type that `@modelcontextprotocol/ext-apps` gives the payload. In the `toolresult` event, which delivers the tool result that mounted the widget, `structuredContent` is typed `Record<string, unknown>`. The fix is to declare the shape his server returns and cast to it once:

```ts
type CartResult = { items?: string[]; createdAt?: number; seq?: number };

let items: string[] = [];

app.addEventListener("toolresult", (params) => {
  const sc = params.structuredContent as CartResult | undefined;
  if (sc?.items) items = sc.items;
});
```

The `| undefined` and the optional fields keep the code honest about results that omit some values.